Two developers at a recipe app disagree about reorganizing their Claude agent's memory store. Jun wants the original kept intact so he can compare before and after. Ana wants the result to land in the store that their code already points to.

The Claude Dreams API supports both. A dream is an asynchronous job that reads a memory store and past sessions and writes a reorganized version of the store. By default it writes its result to a new memory store and doesn't change the input memory store, which is what Jun wants. With `output_behavior` set to `update_existing`, the dream writes its result into the input memory store instead, which suits Ana but means the input store is changed.

Either can call `GET /v1/dreams/{dream_id}` to see `output_behavior` and the output memory store. The Dreams API is in research preview, so these shapes may change without a deprecation period.